# Controlling screenshots and open-file sharing in Claude Desktop

Two separate switches, introduced by Claude Desktop v3.6556.1 (2026-10-22), decide whether screenshots of the screen and other apps are allowed and whether files open in other apps can be shared. Both take a boolean. This JSON, for a local file or bootstrap remote configuration, allows file sharing and disallows screenshots:

```json
{ "workspace": { "quickEntry": { "screenshotsEnabled": false, "fileSharingEnabled": true } } }
```

In an MDM plist or the registry, the screenshot switch is `quickEntryScreenshotsEnabled` and the file switch is `quickEntryFileSharingEnabled`.